`routine_id` is the path parameter of the experimental Claude Code routine fire endpoint, `POST https://api.anthropic.com/v1/claude_code/routines/{routine_id}/fire`. It is a string that identifies which routine (a saved configuration in Claude Code on the web) to run. Despite the parameter's name, its value is prefixed `trig_`, not `routine_`. The value is part of the URL shown in the modal window when an API trigger is added to the routine.